**Is the version header mandatory when deleting an organization member?**

*A colleague told me my removal request will be rejected unless I set `anthropic-version`. I assumed the same. Are we right, and which value should I use?*

For this call the header isn't required. On the Claude API's beta Remove User endpoint (`DELETE /v1/organizations/users/{user_id}`), which removes a member from the organization, `anthropic-version` is an optional string. Anthropic's own curl example for the endpoint does include it, with the value `2026-10-21`:

```bash
-H 'anthropic-version: 2026-10-21'
```

So if you want to follow that example, send `anthropic-version: 2026-10-21` with the `DELETE` request, knowing that the header is optional here.